The **Channels** tab under **Claude's access** in Claude Tag admin settings opens the pages for each scope, meaning each level that Claude's settings can target. All of Slack has a page, each workspace has one, and so does each channel. On these pages an Owner or a Claude Tag admin adds bundles, connectors, plugins, and instructions. The **Claude Tag Admin** permission behind that admin role is available on the Enterprise plan.